**Q: Any rules for what I can rename a Claude API memory store to?**

Yes, two. The new name has to be between 1 and 255 characters long, and it cannot contain control characters. An empty string is therefore too short to be a name. You set it with the `name` body parameter, an optional string or null, on the beta Update a Memory Store endpoint, `POST /v1/memory_stores/{memory_store_id}`:

```json
{"name": "project-memory"}
```

Choose the name with the file system in mind, because sessions created after the rename use it for the store's directory under `/mnt/memory/`. Renaming an archived memory store fails with HTTP status 400.